Minutes after Victor, a network administrator, shipped a rule stopping add-ons from making web requests, his colleagues found that Claude Code's requests to the model were failing with a 403.

Victor's rule is an `http.fetch` hook in a policy mod, a plugin that runs code inside Claude Code. When that hook denies Claude Code's own model requests, they fail with a 403. He can identify those requests by origin: `next.origin.plugin` is `engine` and `next.origin.tier` is `core`. The hook should return `next(e)` for them:

```javascript
on('http.fetch', async ($, e, next) => {
  if (next.origin.plugin === 'engine' && next.origin.tier === 'core') return next(e)
  return { deny: 'your reason' }
})
```

If the hook has a `.catch` handler, the function that runs when the hook throws, that handler needs the same test and must also return `next(e)` for those requests.